**My Claude Code hook adds an allow rule for a GitHub MCP tool, with a `ruleContent` value filled in, and the rule never matches. Why?**

The `ruleContent` field is the cause. In a permission update entry, which a `PermissionRequest` hook returns in `updatedPermissions`, an allow rule for an MCP tool matches only if `ruleContent` is left out. Give the full tool name in `toolName` and nothing else. For `mcp__github__get_issue`, the entry looks like this:

```json
{
  "type": "addRules",
  "rules": [{ "toolName": "mcp__github__get_issue" }],
  "behavior": "allow",
  "destination": "localSettings"
}
```

This differs from a Bash rule such as `Bash(npm test)`, where the specifier `npm test` does go in `ruleContent`.